**Q: Failed compaction, Claude API beta, C#. What do I check on the response?**

Check whether the compaction block's `Content` is null, because null means that compaction failed. After a `client.Beta.Messages.Create` call with the `compact-2026-01-12` flag, walk the `Content` list of the returned `BetaMessage` and use `TryPickCompaction` to find the `BetaCompactionBlock`:

```csharp
foreach (BetaContentBlock block in resp.Content)
{
    if (block.TryPickCompaction(out BetaCompactionBlock? compaction))
    {
        bool failed = compaction.Content is null;
        Console.WriteLine($"compaction failed: {failed}");
    }
}
```

`TryPickCompaction` narrows the Anthropic C# SDK's `BetaContentBlock` union to that one variant and fills the `out` variable. Limit the check to null versus not null. The content itself may contain secrets and must never be printed or logged.